The `display` value for thinking on the Claude API governs how much of Claude's reasoning text a response shows. It has no effect on price: every `display` value produces the same bill. Thinking tokens are charged as output tokens whether they are shown or not, so an application that hides the thinking text still pays for all of the thinking that Claude did.